**Can I pass retrieved passages to Claude without defining a tool?**

*My backend already fetches passages before it calls the Claude Messages API. I assumed `search_result` blocks only work as tool output. Must I fake a tool call?*

You don't have to. The Messages API accepts `search_result` blocks, the content type that lets Claude cite your own documents, in two places: inside a tool result, or directly in a user message. Pre-fetched passages can go straight into the user message content beside your `text` question:

```json
{
  "type": "search_result",
  "source": "https://docs.company.com/guide",
  "title": "User Guide",
  "content": [{ "type": "text", "text": "Important documentation..." }],
  "citations": { "enabled": true }
}
```

The tool result route suits real-time searches, where your custom tool returns the results. Assistant messages that contain search results are rejected.